**A fullness meter and a matching identifier**

Olivia builds a tutoring app with long conversations. She estimates how full the context window is by counting characters, and she keeps a lookup table that maps her own lesson records to the agent's sessions. Version 0.1.52 of the Claude Agent SDK for Python offered a direct answer to both workarounds.

The release added a `get_context_usage()` method to `ClaudeSDKClient`, which queries context window usage by category. Olivia can call it on her client and show the breakdown in place of her character estimate.

It also added a `session_id` option to `ClaudeAgentOptions` for specifying custom session IDs:

```python
options = ClaudeAgentOptions(session_id=lesson_session_id)
```

With that option, her app chooses the session's identifier itself and can save it directly on the lesson record. Both features need version 0.1.52 or later.